**Q: I've been looking at MakeBox for Pinterest for Claude, and I assume it just writes and posts Pins, with boards and stats left to me elsewhere. Is that right?**

No, it does more than that. Alongside creating Pins, the MakeBox for Pinterest plugin for Claude covers Pinterest boards and their sections, a content calendar for planning, and analytics and trends. Its marketplace listing also names a visual workspace that appears in the chat. Organizing boards, planning what goes out when and reading performance figures are therefore all within the plugin's described scope, together with publishing and scheduling.